`bar-prep-questions`, the bar drilling skill in the law-student plugin of Anthropic's claude-for-legal repository, tells Claude what to do once a student answers a question. Claude is to explain why the answer was right or wrong and to track patterns in the student's misses. Where the Uniform Bar Exam (UBE) or majority rule differs from the rule in the student's jurisdiction, the skill also directs Claude to explain that split explicitly in the answer.